Showing users a brief note of what Claude Fable 5.2 found and plans next takes a request setting and a rendering change. On the rendering side, the client displays every `thinking` block between tool calls that contains text. On the request side, there is a choice. For updates plus a summary of the model's reasoning, use `"summarized"`. For just a short summary of each update, send the beta header `thinking-display-updates-2026-08-18` and use `"updates"`. Both are values of `thinking.display`, whose default, `"omitted"`, leaves the update text empty.